**Saw an `@` followed by a file path in someone's `ant` command. Is that a typo, or does it mean something?**

It means something. In `ant`, Anthropic's command-line tool for the Claude API, that syntax is an `@path` reference. The CLI takes the file found at that path and inlines its contents into a string field of the request.

The benefit shows up when the text for a field already exists on disk, such as a long prompt. You point at the file, and its contents become the field's value, so nothing has to be pasted onto the command line. File inlining is one of the things `ant` gives you compared with `curl`, alongside request bodies built from typed flags or YAML on stdin.